**New to compaction on the Claude API: once I have the summary, what order do the messages go in?**

*I summarized my older turns and held back the recent ones. Does the summary come before or after them?*

Before. In keep-tail compaction (beta, header `compact-2026-09-04`), the follow-up request has three parts in a fixed sequence: the compaction block that the API returned as the summary, then the turns you kept, then the new `user` message. In Python, with `summary` as the compaction response and `recent` as the kept messages:

```python
history = [{"role": "assistant", "content": summary.content}, *recent]
history.append({"role": "user", "content": question})
```

Pass `history` as `messages` to `client.beta.messages.create`, with `betas=["compact-2026-09-04"]` on this request too. Build this history only when `summary.stop_reason` is `"compaction"`.